Small flyer orders at a print shop are imposed in seconds, while a catalog can take a quarter of an hour. Claude writes code that calls the shop's `impose_pages` tool for each order, and the developer wonders how to answer the long ones.

This is programmatic tool calling on the Claude Messages API, and the code waits about 4 minutes for a result. A call made by code can't be async, so `status: "running"` returns the 400 error ``a `tool_result` for a call made by a program``.

For a flyer, which finishes inside that window, send one final result when the work is done. For a catalog, send one final result within the window and say in it that the work continues. Claude can get the output from a later tool call, for example to a custom `check_imposition` tool that reports the job's status.